`approve` and `run_custom_tool` are functions that the developer writes for a Rust loop streaming Claude Managed Agents (beta) session events over SSE. The first decides whether a paused tool call may proceed, and the second executes a custom tool. Each receives the tool's name and its input as a `serde_json::Value`, so the project needs `cargo add serde_json`.

```rust
let allowed: bool = approve(&call.name, &call.input);
let output: String = run_custom_tool(name, input); // name: &str, input: &serde_json::Value
```